"The Future of AI at Work: Introducing Cowork" is an Anthropic webinar that includes live demos of multi-step workflows. The demonstrated use cases include research synthesis, document creation and data extraction. A further part covers how to get started, with practical guidance for admins and teams on rolling out Cowork, the product that the webinar introduces.